**Assembling a streamed message without losing signatures**

Applications that piece together a streamed Claude API response themselves can lose the `signature_delta` event. A signature that is cut short, changed or sent empty gets this 400 error on the next request:

```text
messages.{i}.content.{j}: Invalid `signature` in `thinking` block
```

Building the message with the SDK's helper keeps that event, and the whole signature should be stored. The signature belongs to the content that carries Claude's reasoning, which arrives as thinking blocks (`thinking`) and redacted thinking blocks (`redacted_thinking`), each returned exactly as received.